More than 40 hours a month once spent on manual reporting, and 90% of the vulnerability noise that needed human review, are two burdens that a claude.com case study says were removed for security teams. The 40-hour figure appears per enterprise customer in the study's summary but is attributed to individual analysts in its results. The company behind both numbers is Cogent, which builds security agents with Claude.